**Q: Can I point the GitHub MCP server at our GHES hostname and use it from Claude Code?**

No. The GitHub MCP (Model Context Protocol) server does not work with GitHub Enterprise Server (GHES) instances, so Claude Code lists it as unsupported for GHES. It is one of two unsupported features, the other being contribution metrics. The rest of the integration, available on Team and Enterprise plans, doesn't share this limit: cloud sessions, Code Review, teleport sessions, plugin marketplaces, and GitHub Actions with manual workflow setup are all supported on GHES, and so is Claude Security, in public beta for Enterprise plans. Plan your GHES workflow without the GitHub MCP server.